# Troubleshooting: Claude's Analysis Leaves Out Important Angles

**Symptom.** You ask Claude to explain why a sales team's performance dropped 30% last quarter, and the answer does not examine some of the areas you care about.

**Likely cause.** The prompt states the question but gives no direction on how to approach it. Market conditions, individual performance, organizational changes and customer feedback are areas that Claude might not naturally explore unless the prompt points to them.

**Fix.** Add process steps, which are specific steps for the model to follow:

```
Analyze why the sales team's performance dropped 30% last quarter.

1. Consider market conditions
2. Consider individual performance
3. Consider organizational changes
4. Consider customer feedback
```

**Why the fix works.** Given steps, Claude thinks through different options and considerations ahead of generating its final response. Naming the four areas forces each of them into that thinking.

**Where else it applies.** Process steps are especially worthwhile in decision-making scenarios, in critical thinking tasks, in the troubleshooting of complex problems, and whenever you want Claude to consider multiple perspectives.

**A common worry.** Spelling out steps can feel like micromanaging the model, but that is not the purpose. Claude, like any tool, performs better with clear instructions covering both what you want and how to get there. The steps set up the conditions under which it can succeed.